Halfway through a creation dialog in the Claude Console, an admin at a board-game publisher realizes the organization has a GitHub Actions issuer registered but no rule granting permission for this job. She is connecting a Claude agent to a private rules-lookup MCP server and assumes she must cancel and start over.

She can stay where she is. When creating one of the MCP tunnels on Claude Platform (research preview), turning on **Set up programmatic access** reveals a **Federation rule** picker. It offers two paths: select an existing federation rule that has the `workspace:manage_tunnels` scope, or click **Create federation rule** to make one inline.

The rule is part of Workload Identity Federation, which lets the tunnel stack in her network mint short-lived API tokens from her identity provider. Her role must be able to manage federation rules, and the rule's service account must be added to the tunnel's workspace.